Sometimes a Claude Enterprise admin wants to hear from members directly, in addition to reading usage and spend figures. The admin can write a few brief questions in the Analytics area of the account, and members respond from inside Claude itself. Claude Enterprise calls these admin-created questions surveys.